**Practice set: predict the resolved `injection_location`**

In Claude Managed Agents (beta), an `environment_variable` vault credential reaches the sandbox as an opaque placeholder. Its `injection_location` object, with booleans `header` and `body`, decides where in an outbound request the placeholder becomes the real secret. Predict each outcome before reading the answer.

**1. Create with `{"body": true}`.**
The credential is body-only. Inside an object supplied on create, the missing `header` defaults to `false`.

**2. Create with no `injection_location` at all.**
Both `header` and `body` are enabled.

**3. Update the credential from question 2 with `{"body": false}`.**
Body substitution turns off and `header` remains `true`. An update merges each field on its own and does not apply the create defaults.

**4. Update the result of question 3 with `{"header": false}`.**
The API answers 400. After the merge no location would be enabled, and a credential needs at least one.

**5. Send `{"header": true, "body": null}`.**
This is also a 400, with the message "omit the field instead". The same applies when the entire object is `null`.

**6. After question 1, which fields does the response contain?**
Both, with resolved values: `header` is `false` and `body` is `true`.

**7. With the header-only credential from question 3, a client writes the variable into a request body bound for an allowed host. What arrives?**
The third party receives the literal placeholder string, since a disabled location is neither substituted nor stripped. A destination outside the credential's `networking.allowed_hosts` produces the same symptom.